**Client-side refusal fallback middleware: where it's absent**

The client-side refusal fallback middleware (beta) retries refused Claude requests, but a few tools can't use it. The Rust SDK doesn't include it, and neither does the `ant` CLI. PHP has the middleware, yet its clients for Amazon Bedrock (`bedrock-mantle`) and Microsoft Foundry have no beta namespace, and the middleware handles only beta-namespace Create a Message calls. With those two PHP clients, the developer writes the retry.